**`POST /rest/api/contentbody/convert/async/{to}` (Confluence Cloud v1)**

This v1 endpoint converts Confluence content from one body format to another. The target format goes in the path as `{to}`, the request body holds `representation` and `value`, and the response is an `asyncId`. According to the API reference in the confluence plugin of Anthropic's claude-tag-plugins repository, the synchronous `/contentbody/convert/{to}` was removed in April 2025, leaving only this async form.

```
POST /rest/api/contentbody/convert/async/{to}
body:    {"representation":"atlas_doc_format"|"storage"|"editor","value":"..."}
returns: {"asyncId":"..."}
```